Adding Premium seats, at $15 per user per month, is one way to generate a charge in a Claude Team plan for scientists workspace that so far has held only free Standard seats. Until some charge appears, such a workspace is invoiced $0 a month, and any value left over from a prepaid annual Team term waits untouched on its billing account. That waiting value is the account credit issued when the discount was applied partway through the annual term, and it is not refunded to the original payment method.